**Q: Someone on our team marked a control as an accepted risk on the Security posture page in claude.ai. Does that hold forever?**

Not necessarily. That record is an attestation, a person's statement of how the organization stands on a recommended security control. It stays in effect until one of three things happens:

* Someone clears or changes it.
* Its end date, `review_date`, arrives. Security posture sets the date 90 days after the save, unless the person chooses to save without an end date.
* On an automatic control (rated by a check) or an information-only control (reported, not rated), the current value changes. For an accepted risk on some automatic controls, the check passing also ends it.

An attestation with no end date can still end through the first or third route.